A freelancer inherits three client projects: a deposition summarizer on Claude Opus 4.7, a garden-center chatbot on Claude Opus 4.5, and a board-game rules helper on Claude Opus 4.1. Each sends beta headers, the opt-in flags on Messages API requests, and all three are moving to Claude Opus 5.6. She needs to know which ones can go.

The list depends on the starting model:

| Migrating from | Remove |
|---|---|
| Claude Opus 4.7 or 4.6 | Any header sent for the 1M token context window |
| Claude Opus 4.5 | `interleaved-thinking-2025-05-14`, `effort-2025-11-24` |
| Claude Opus 4.1 | `interleaved-thinking-2025-05-14`, `token-efficient-tools-2025-02-19`, `output-128k-2025-02-19` |

The summarizer keeps its long inputs, since Claude Opus 5.6 serves its full 1M token context window without a beta header. The chatbot drops two headers, and the rules helper drops three.